**Q: Which tools in Pine Labs Payments Assistant deal with payments data? Exact names, please.**

Pine Labs Payments Assistant, the Claude marketplace plugin that connects Claude to a Pine Labs merchant account, has nine tools on the payments-data side:

- `get_order_details`
- `search_transaction`
- `get_settlement`
- `get_payment_link`
- `get_plans`
- `get_subscriptions`
- `get_presentation`
- `get_merchant_success_rate`
- `get_bin_details`

The plugin's stated capabilities in this area are order and transaction lookups, settlement tracking, payment link monitoring, review of subscription plans, subscriptions and subscription presentations, and success-rate checks. Its payments, settlement, subscription and reporting tools are read-only, meaning that they retrieve and explain data.